An analytics engineer at an education company has been handed a chart splitting the team's code into work done with AI help and work done without it. Before he presents it, he wants to know how anything gets sorted into the first group.

For Claude Code contribution metrics, released in public beta on January 29, 2026, Anthropic explains the method: contribution data is calculated by matching Claude Code session activity with GitHub commits and pull requests (PRs, proposed code changes). Anthropic says it calculates this conservatively. Only code where it has high confidence in Claude Code's involvement is counted as assisted.

When he presents the chart, he can say that the assisted figure comes from matching sessions to commits and PRs, and that according to Anthropic it includes only high-confidence matches.